Keeping model cost under control in a Claude Code dynamic workflow, a script that runs many subagents, comes down to two habits. When you describe the task, tell Claude that stages which don't require the strongest model should use a smaller one. And if you normally move to a smaller model for everyday work, confirm which model the session is on before a big run by looking at `/model`.